**Q: When is the project and tag reporting API the wrong tool? I'd hate to write code for something that already exists.**

Two needs are better served elsewhere than by the Usage and Cost Analytics API's beta reports by project and project tag for Claude Enterprise.

For totals or a CSV file with no programming, open the spend by project or tag page in claude.ai at claude.ai/admin-settings/usage/projects. Its limit is that you can choose only from the periods it offers. Its totals also include tags on chats and sessions, which project tag reports leave out.

For setting a spend limit on each member of your organization, use the Spend Limits API.